**Briefing: Claude Cowork expands beyond the laptop (July 7, 2026)**

**What was announced.** On July 7, 2026, Anthropic said that Claude Cowork, its product for handing tasks to Claude, was coming to mobile and web. The aim was for a user's sessions and files to go with them on any device. Access was in beta and staged: it was to roll out over the following several weeks, beginning with Max users, and more plans were to follow.

**Why Anthropic made the change.** Anthropic's explanation was that people keep giving Claude bigger jobs, and work of that size does not fit in one sitting. In Anthropic's description, it accumulates overnight, between meetings and on the train. Until the launch, Cowork lived on the user's laptop, which meant the work halted whenever the user stepped away.

**Interface changes.** The same update brought chat and Cowork together. On web and desktop, the two now share one home, and a user's projects and artifacts live together across both. Anthropic summarized the effect with the line "Delegating is now as easy as asking."

**Usage limits.** To mark the launch, Anthropic extended doubled Cowork usage limits through August 5. It presented the extension as room to try bigger tasks.